**Output formats in the growth-pulse skill**

The growth-pulse skill, part of Anthropic's Small Business plugin in the anthropics/knowledge-work-plugins repository, produces a "pulse": a report on whether a small business's growth engine is working. It is built from five views: channel trend, funnel conversion, campaign return, product performance and customer sentiment. The skill tells Claude to deliver the full pulse alongside the chat version, as an addition and never a replacement. The format comes from the `Output preference` in the owner's `## Business context` block, a shared rule kept in `../../shared/artifact-style.md`. A markdown file is never the default.

The default is a visual artifact, an HTML page in the house style. Every view has its own panel. Revenue trend, cost per lead and win rate appear as stat tiles, each with its comparison as the context line. Campaign return and product performance are tables with tabular-nums spend and revenue columns. Each view's status becomes a pill reading good, warn or critical, or n/a in plain text, and the three ranked actions close the page in their own panel. A preference of "Best for skill" also yields this page, because five views compare best side by side on one screen.

An owner who prefers docx or md receives the same content as a DOCX or markdown file. A notion preference produces a Notion page created through the connector, at a named destination and never overwriting. A canva preference produces a new Canva Doc each run, named with the date, with tables turned into lists. If Notion or Canva is not connected, Claude is to fall back to the visual artifact and say that is why.

Two of the skill's four reference files shape this output: `reference/output_template.md` gives the exact structure and `reference/thresholds.md` gives the status cutoffs. The others are `reference/data_sources.md` and `reference/gotchas.md`.